**Q: With the Qodo Skills plugin, where do my team's coding standards come from, and at which stages do they get used?**

They come from the Qodo API. The skill responsible is `get-qodo-rules`, one of the two core skills in the Qodo Skills plugin for Claude Code. It fetches your team's coding standards from that API and then applies them in three kinds of task: code generation, refactoring, and review. That means the standards are used when new code is being written, when existing code is being restructured, and when code is being reviewed. To load them, say "get qodo rules" or "load coding rules" before you write or modify code.